**Q: Which Claude models demand the longest prompt before caching kicks in? My guess is the oldest ones.**

That guess misses. The highest minimum cacheable prefix, 4096 tokens, belongs to Claude Opus 4.6, Opus 4.5 and Haiku 4.5. The older Opus 4 needs only 1024 tokens, and the newest models such as Claude Opus 5 need 512, so the number doesn't move in one direction across generations.

A 3K-token prompt shows the effect. With a `cache_control` marker it caches on Claude Opus 5, Opus 4.8 and Sonnet 4.6, yet on Opus 4.6 or Haiku 4.5 it is silently not cached. The Claude API returns no error there, only `cache_creation_input_tokens: 0`, so check the minimum for each model version separately.